The `print-credentials` action under `ant auth` passes the active credential of the `ant` CLI (Anthropic's shell tool for the Claude API) to a subprocess or a raw-HTTP script. Its flag decides the output:

| Invocation | Output |
|---|---|
| `ant auth print-credentials --access-token` | The bare access token, for curl's `Authorization` header |
| `ant auth print-credentials --env` | Variable lines in .env format |
| `ant auth print-credentials` | The entire credentials JSON |

The unflagged form is not a token and should not be used in a header.